A Claude artifact can have its own icon and run in its own window on a Mac or Windows computer once it has been installed as a desktop app. This capability was rolling out in beta as of November 24, 2026, the date of the Claude changelog entry in which Anthropic announced it. That entry files the feature under the product Claude, the feature Artifacts and the surface Desktop, and is titled "Install Claude artifacts as apps."